**Edit, analyze or generate: the verb points to the Skill**

The action you need narrows the choice among Anthropic's pre-built Agent Skills in the Claude API. Editing as well as creating is the job of the PowerPoint Skill for presentations and the Word Skill for documents, identified as `pptx` and `docx`. Analyzing a spreadsheet, or creating one, belongs to the Excel Skill, `xlsx`. Producing a PDF document is handled by the Skill named `pdf`.